**`client.beta.sessions.events.send` for GitHub tasks (Python)**

`client.beta.sessions.events.send` delivers events to a Claude Managed Agents (beta) session. For GitHub work, the event has the type `user.message` and its `content` holds a `text` block with an ordinary written request. The session ID comes first, followed by the `events` list:

```python
client.beta.sessions.events.send(
    session.id,
    events=[
        {
            "type": "user.message",
            "content": [
                {
                    "type": "text",
                    "text": "Fix the type error in src/utils.ts, commit it to a new branch, and push it.",
                },
            ],
        },
    ],
)
```

An agent connected to the GitHub MCP server can create the branch, commit the change and push it.